A freelance web designer works in Claude Code during the day and keeps Claude Desktop open on the same laptop. He rarely updates either one, and a colleague has mentioned that auto mode might stop working for older installs. He wants to know which versions are safe.

Anthropic's deprecation notice of December 18, 2026 gives the minimums. Claude Code must be at version 2.1.345 or later, and Claude Desktop must be at version 19.9903.1 or later.

The reason is a change taking effect on February 16, 2027: auto mode will then require server-side safety checks, and client-side checks will stop working. He should check both applications separately, since each has its own version number, and update them before that date to keep using auto mode.